While tidying a shared HTTP client, Dmitri found a line that adds `anthropic-beta: ce-plugins-2026-09-01` to a request that fetches a Plugin's release history. He wants to delete it but is unsure whether the call will still work.

The call is List Plugin Versions, `GET /v1/organizations/plugins/{plugin_id}/versions`, in Anthropic's Plugins API for Claude Enterprise organizations. The endpoint accepts that beta header but does not require it, so Dmitri may keep it or remove it. Removing it has one consequence: a request without the header must send `anthropic-version`. This request omits the beta header and meets that rule:

```bash
curl https://api.anthropic.com/v1/organizations/plugins/$PLUGIN_ID/versions \
    -H 'anthropic-version: 2026-10-21' \
    -H "Authorization: Bearer $ANTHROPIC_API_KEY"
```

Before deleting the line, he should confirm that the client sets `anthropic-version` on this call.